# Remote MCP Servers and Claude's Custom Connectors

The Model Context Protocol (MCP) is an open standard through which an AI application, called an MCP client, works with servers that supply it with capabilities. A server can run locally, on the user's own computer, or remotely. A remote MCP server behaves much like a local one, with one difference: it is hosted on the internet instead of on the user's machine.

Such a server offers three kinds of things to Claude: tools, prompts and resources. Claude draws on them to carry out tasks on the user's behalf. What stands behind the server can vary widely. Project management tools, documentation systems and code repositories are typical examples, and any other service with an API can be integrated in the same way.

In Claude, the feature that links to these servers is the Custom Connector. It is the bridge between Claude and a remote MCP server, and it lets Claude work inside a person's software and draw on the context held in their external tools. A Custom Connector serves two situations:

- A third-party developer already provides a remote MCP server, and the user connects Claude to it.
- The user builds their own remote MCP server in order to connect Claude with any tool.

Remote MCP support is not unique to Claude. Many MCP clients can now connect to remote servers. "Custom Connectors" is the name of Claude's implementation, and the underlying concepts carry over broadly to other MCP-compatible clients.

Before connecting to a remote server, a user should verify that it is authentic and comes from a trusted source, and should be cautious about granting it access to sensitive data or systems.